**Pairing session: three snags on the way to a working admin call**

Mei was helping Idris get an `org:admin` access token for the Claude Admin API, which manages organization members, workspaces, invites and API keys.

His `ant auth login --profile admin --admin` failed with `This organization doesn't allow signing in without an API key`. Mei explained that `--admin` adds `org:admin` to the scopes a sign-in already requests, extending its reach from one workspace to the whole organization. For this error, she said, the flag gets replaced:

```bash
unset ANTHROPIC_API_KEY
ant auth login --profile admin --scope "org:admin"
export ANTHROPIC_AUTH_TOKEN=$(ant auth print-credentials \
  --profile admin --access-token)
```

She warned him that this token manages the organization but can't call Claude. They tested it with the Anthropic Python SDK, whose default client picks up a token from `ANTHROPIC_AUTH_TOKEN` or an Admin API key from `ANTHROPIC_API_KEY`:

```python
client = anthropic.Anthropic()
organization = client.organization.retrieve()
print(organization.id, organization.name)
```

The organization info endpoint answered, and the `id` and `name` printed.

Later the same script returned 401. Mei told him the token is short-lived and nothing renews it in the variable. Rerunning the `export` fixed it. Had the 401s continued, the next step was the same `ant auth login` command he had used, followed by the `export` again.

Idris then activated another profile and was surprised that calls in that shell still ran with the token. With it exported and `ANTHROPIC_API_KEY` unset, the SDK and `ant` CLI send it on every call, whichever profile is active. Mei added that his sign-in had made `admin` the active profile in his other shells too, where clients using it could run as an admin until he switched back.